Back from two weeks of leave, product marketer Amara faces hundreds of unread Slack messages. She only needs to know what was decided about the launch, and scrolling through channels is taking her morning.

The Slack connector, available on Team and Enterprise plans, lets Claude in claude.ai do the searching. Her organization has enabled it and she has already connected her account. In a claude.ai conversation she selects **+** at the lower left of the message box, selects **Connectors**, and turns on **Slack**. Then she asks:

* What did the team decide about the launch date in #product-planning last week?
* Find the thread about the vendor contract renewal and summarize it

Claude searches the workspace's channels, direct messages, and files, and answers from what it finds there.